An administrator who deletes a classic project, the chat-bundling kind, through the Compliance API may expect everything inside it to disappear. One kind of item stays after Delete project and cannot be deleted by any endpoint the API offers to Claude Enterprise organizations. Its owning user can remove it from within claude.ai. The items in question are the project's Cowork scheduled tasks.